**Troubleshooting: wrong parameter shapes in the Anthropic Go SDK**

Some Claude API inputs in Go are plain structs, some are unions (structs in which you set one `Of...` variant), and some are built by helpers. These entries cover mix-ups between them.

**You are hunting for the media type to put on a PDF.** Leave it out. `anthropic.NewDocumentBlock` is generic over the source type and sets `MediaType` and `Type` on its own.

**You have a link or raw text, with no PDF bytes to encode.** `Base64PDFSourceParam` is one of several options. Give the helper `anthropic.URLPDFSourceParam{URL: "https://..."}` for a hosted PDF, or `anthropic.PlainTextSourceParam{Data: "..."}` for text.

**You have a local PDF and passed its raw bytes.** Encode them first:

```go
b64 := base64.StdEncoding.EncodeToString(pdfBytes)
msg := anthropic.NewUserMessage(
    anthropic.NewDocumentBlock(anthropic.Base64PDFSourceParam{Data: b64}),
    anthropic.NewTextBlock("Summarize this document"),
)
```

**You wrote all three tool-clearing settings the same way.** This concerns `BetaClearToolUses20250919EditParam`, the context-editing type that clears old tool results under the beta `context-management-2025-06-27`. Its fields differ in shape. `Trigger` alone is a union, `BetaClearToolUses20250919EditTriggerUnionParam`, and needs a variant such as `OfInputTokens` holding a pointer. `Keep` and `ClearAtLeast` take ordinary struct values with no wrapper. The values below are illustrative:

```go
Trigger:      anthropic.BetaClearToolUses20250919EditTriggerUnionParam{OfInputTokens: &anthropic.BetaInputTokensTriggerParam{Value: 30000}},
Keep:         anthropic.BetaToolUsesKeepParam{Value: 3},
ClearAtLeast: anthropic.BetaInputTokensClearAtLeastParam{Value: 5000},
```